**Am I right that I can just tell Claude the name of a saved search or folder in Epiq Discover, without looking up some internal identifier?**

That's right. The Epiq Discover tools in the Claude marketplace accept names and resolve them server-side. This works for six kinds of object on the eDiscovery platform: a project, a saved search, a folder, a tag, a coding form and a production template. When a name is ambiguous, the tool returns the candidate list. For example, a folder name that could refer to more than one folder brings back the possible matches, and the intended one can then be picked from that list.